**`invalid_scope` or missing groups on Claude apps gateway refreshes**

An `invalid_scope` rejection during session refresh can arise when the Claude apps gateway repeats its full scope list to an identity provider that granted only part of it. Adding entries to `oidc.scopes` can trigger this for sessions already open. The repeating behavior comes from `oidc.scope_on_refresh: true`, available with Claude Code v2.1.260 or later on the gateway server, and the remedy for failures at `token_endpoint` is to unset that key. A second pitfall of the same setting concerns groups: if they gate sign-in or select policies but the refreshed id_token lacks them, add `userinfo_fallback: true` so the userinfo endpoint supplies them.